Bringing on one engineer a month rather than three at once spreads out one-time costs, keeps the initial burn increase smaller, improves how well new hires integrate and lowers risk, according to a sample analysis for the invented company TechStart Inc. For those reasons the analysis ranks staggered hiring as its best risk-adjusted option. Its approval of the three senior hires is conditional and comes with milestone-based gates. The analysis is `hiring_decision.md`, a sample report in the chief of staff agent folder of Anthropic's claude-cookbooks repository.